At a civic hackathon, four volunteers point an agent at their public bus-timetable viewer. They supply no credentials, reasoning that anyone can already see the code. The agent fixes a date bug and commits it, yet the fix never reaches GitHub.

This is the expected behavior of a `github_repository` resource in Claude Managed Agents (beta). A public repository clones without a token and the agent can commit in its clone, but `git push` fails. The `authorization_token` field holds the GitHub token used both to clone and to push, so it belongs on the resource whenever commits must leave the sandbox, public repository or not. In Python:

```python
resources = [
    {
        "type": "github_repository",
        "url": "https://github.com/civic-hack/bus-times",
        "authorization_token": "ghp_your_github_token",
    },
]
```

The volunteers should use a fine-grained personal access token with the minimum required permissions.